An engineering manager following an outage from her phone wants to see where things stand without scrolling through a wall of text. While @Claude is still working, the `incident-investigate` skill of the claude-tag-oncall plugin keeps its interim updates short. Each update has a bold header, written as

```
**TL;DR:**
```

over at most two short sentences. The update also lists the one or two leads that Claude is working, three at the most. When a chart or flow chart explains the cause or gives evidence for it, Claude renders it to an image and posts it as its own Slack message. The full ranked report and its tables are held back for the final post, so the manager does not have to read them in the middle of the investigation.